Claude Cowork's built-in browser is exposed to prompt injection, according to Anthropic. Prompt injection here means instructions hidden in a webpage that try to redirect Claude. Anthropic's August 26, 2026 announcement states that the built-in browser carries the same prompt injection risks as any AI agent that acts in a browser.